Chen, a developer deciding where to volunteer in the Model Context Protocol (MCP) community, wants to compare several groups without digging through chat history. Meanwhile a friend forming a new group asks whether she can write her founding document in free form.

Both are served by the standardized charter template in SEP-2149, a Final process proposal created 2025-01-15. Every MCP Working Group and Interest Group must maintain a charter following its structure. The proposal gives four reasons for standardizing:

- All groups address critical governance questions.
- Community members can more easily understand any group's operations.
- Forming a new group takes less overhead.
- Explicit documentation creates accountability.

Chen can read the same sections in each charter, and his friend fills in the template rather than designing a format. SEP-2149 is a historical record of the accepted design and omits later changes.